The `.ssh` folder of the user's Windows profile is the folder that a non-Microsoft OpenSSH client uses for Claude Desktop's SSH remote session connections, whether the client is Git for Windows under Program Files or a per-user copy. Git Bash can use another folder, so a key or `known_hosts` entry that works in Git Bash can be missing for Claude Desktop. For system-wide settings, the client reads `etc\ssh` under Git's folder instead of `%ProgramData%\ssh`.